# How to Get a Trigger Eval Set Reviewed and Running with skill-creator

These steps follow the instructions that the skill-creator skill, from Anthropic's claude-plugins-official repository, gives Claude for optimizing a skill's description. They start from an eval set: a JSON array of 20 objects, each with a `"query"` string and a `"should_trigger"` boolean, of which 8-10 should trigger the skill and 8-10 should not.

1. Read the HTML template at `assets/eval_review.html`.
2. Replace `__EVAL_DATA_PLACEHOLDER__` with the JSON array of eval items. Put no quotes around it, because it is a JavaScript variable assignment.
3. Replace `__SKILL_NAME_PLACEHOLDER__` with the skill's name and `__SKILL_DESCRIPTION_PLACEHOLDER__` with its current description.
4. Write the result to a temp file and open it:

```bash
open /tmp/eval_review_<skill-name>.html
```

5. Let the user work through the page. They can edit queries, toggle should-trigger, and add or remove entries before clicking "Export Eval Set".
6. Collect the export from `~/Downloads/eval_set.json`. Check the Downloads folder for the most recent version in case there are several, such as `eval_set (1).json`.
7. Save the eval set to the workspace and start the optimization loop in the background:

```bash
python -m scripts.run_loop \
  --eval-set <path-to-trigger-eval.json> \
  --skill-path <path-to-skill> \
  --model <model-id-powering-this-session> \
  --max-iterations 5 \
  --verbose
```

8. Tail the output periodically while it runs, and tell the user which iteration the loop has reached and what the scores look like.

Skill-creator insists that the user review matters, in its words because "bad eval queries lead to bad descriptions."